An environment key from the Claude Console is the wrong credential for the Claude Platform on AWS endpoint, which doesn't accept it. For Claude Managed Agents on that platform, a worker serving a self-hosted environment has two valid ways to authenticate: AWS IAM, using SigV4, or an API key that was generated in the AWS Console. This is one of three points where Claude Platform on AWS differs from first-party Claude Managed Agents.